"On by default" and "always on" are different states, and reasoning between tool calls has one of each on Claude Platform. For the Messages API it is the default. For Managed Agents it is constant, because that product configures adaptive thinking on its own and this kind of reasoning comes as part of adaptive thinking. The feature's name is interleaved thinking. Claude Opus 4.5 and Claude Haiku 4.5 follow a separate path, needing both a beta and the deprecated extended thinking.